The comps-analysis skill, Anthropic's guide for comparable company analysis in the anthropics/financial-services repository, sums up its philosophy as "Build the right structure first, then let the data tell the story." In practice it describes a sequence: start with headers that force strategic thinking about what matters, input clean data, build transparent formulas and let statistics emerge automatically. It also holds that a good comp should be immediately readable by someone who didn't build it.